**Catching invalid slash commands at commit time**

Validation of Claude Code slash commands can happen before a commit by examining only the staged command files, found with this pipeline:

```bash
git diff --cached --name-only | grep "\.claude/commands/.*\.md"
```

Each match is run through `./scripts/validate-command.sh`, the structure validator. An empty list prints "No commands changed" and ends with exit code 0, while the first failing file stops the loop with exit code 1. The testing-strategies reference of plugin-dev's command-development skill implements this as a Git hook at `.git/hooks/pre-commit`.